Sellers who want their Salesforce accounts, opportunities, and pipeline available inside Claude can get them through a plugin that respects the access rights they already hold in Salesforce. Those existing permissions set what comes into Claude. Anthropic developed this plugin together with Salesforce and launched it as a beta under the name Salesforce in Claude.